Optilogic, a supply chain platform listed in the Claude Marketplace, says in its listing that it can analyze demand at the level of the SKU (stock-keeping unit) and the location, then trace how that demand is served across the network. The same listing says it answers both strategic and tactical routing questions, with the aim of cost savings and service level improvements.